**In the Zoom Video SDK GTK quickstart, the interface code sits directly on top of the SDK with nothing between them, right?**

Not quite, since there is a layer in the middle. The Zoom plugin's video-sdk/linux skill describes videosdk-linux-gtk-quickstart as three tiers: the GTK user interface on top, a video processing layer beneath it, and the Zoom Video SDK at the bottom. The middle tier links `VideoRenderer`, `VideoDisplayBridge` and a device manager.

Four components are named as key. `VideoRenderer` is the rendering engine, based on SDL2, and `VideoDisplayBridge` is the connection from the SDK to that renderer. `PreviewVideoHandler` covers the camera preview, and `RemoteVideoRawDataHandler` covers video from remote participants.